**Q: We're building a supervisor agent that hands jobs to sub-agents over MCP. Since that relies on Tasks, does the Tasks and Events WG decide whether MCP gets an Agents Extension?**

No. Evaluating agent-backed Model Context Protocol (MCP) use cases, and a possible Agents Extension, belongs to the MCP Agents IG and is out of scope for the Tasks and Events Working Group. The dependency you noticed is real: agent-as-tool, remote-agent, and supervisor/sub-agent patterns depend on Tasks (MCP's durable asynchronous execution) and on task completion notifications. The two groups split the work accordingly. The Agents IG provides use cases and requirements, and the Tasks and Events WG owns the protocol surface.